**Sanity check before adding `ant apply` to a build machine**

*Our CI image has had Anthropic's `ant` CLI baked in for a while. What should I verify before the pipeline starts syncing Managed Agents files with it?*

Check the installed version first:

```sh
ant --version
```

The number should be 2.18.0 or newer. An older CLI can refuse to apply some agent and deployment files, so a run that works for one resource doesn't prove that the rest will go through. If the image is behind, running the install script again upgrades `ant` on Linux, WSL and macOS:

```sh
curl -fsSL https://platform.claude.com/install/ant.sh | sh
```